**Q: With Xero, do I still need my payment processor's settlement CSV for the month-end close?**

Sometimes. The month-end-prep skill in Anthropic's Small Business plugin matches processor lines that are already reconciled in Xero to the processor's settlement report, net amount to net amount, for fee verification. It keeps the settlement CSV path in two cases: when a processor has no bank feed, and when the owner wants fees checked. If a payout has no bank line in Xero at all, because the feed is not set up or the bank is a manual one, the skill falls back to the CSV match described in its `paypal-settlements.md` reference.